**The Argo CD resync after MCP tunnel setup cleanup**

The new Argo CD sync is the last step in recovering a Claude Enterprise MCP tunnel whose sync failed at setup. Start it once the setup error is corrected and the leftovers, including the `mcp-tunnel-setup` Job, are deleted. One retry may be needed: when this sync fails immediately and shows the message from the first sync, run the sync one more time.